**I assumed that applying the HIPAA configuration switches off anything the BAA doesn't cover. Fast mode still works in Claude Code, so it must be fine for PHI, right?**

No, a feature can work and still be uncovered. Fast mode in Claude Code, which is in research preview, is not covered under Anthropic's Business Associate Agreement (BAA) in a Claude Enterprise organization with the HIPAA configuration applied. Keep protected health information (PHI) out of it. Fast mode is off until an Owner turns it on in Organization settings > Claude Code, and applying the HIPAA configuration doesn't change that setting. If an Owner enabled fast mode earlier, it stays enabled afterward, so an Owner should check the setting there.